**Q: Surely Claude Haiku 5.5 will phone a smarter model on its own once the questions get tough enough?**

Don't count on it. Anthropic gave Claude Haiku 5.5 and Claude Sonnet 5.5 a Claude Opus 5.5 advisor, using the beta advisor tool, and ran them on GPQA Diamond at their default effort (`medium` for Haiku 5.5, `high` for Sonnet 5.5). Neither model consulted the advisor on any of the 198 questions, in two runs each. No system prompt asked for consultations.

Scores stayed within run-to-run noise of each model running alone, yet cost per question rose 12% for Haiku 5.5 and 25% for Sonnet 5.5. Measure the consult rate on your own tasks.